# Troubleshooting: two warnings in a Claude Desktop SSH remote session

An SSH remote session in Claude Desktop runs Claude Code on the host. Two warnings can appear there, the session continues under both, and they have different fixes.

## The `overridden` warning caused by excluded commands

**Symptom:** `sshHostSandboxUnavailable` is set to `refuse`, yet the session started and shows the sandbox's `overridden` warning.

**A cause to check:** Claude Code reported commands listed in `sandbox.excludedCommands`. The sandbox doesn't cover those commands, and `refuse` responds with the warning rather than stopping the session.

**Fix:** Delete the entries in two places: the SSH user's `~/.claude/settings.json` on the host, and the Claude Code managed settings in effect there. Changing `parentSettingsBehavior` to `"merge"` leaves this warning in place.

## "Your organization's policy isn't fully applied on <host>"

**Symptom:** In Claude Desktop 3.6556.1 or later, the session shows this message with advice to check the host's Claude Code managed settings. It lists the missing limits when Claude Code says which settings it applies. On a device that uses the local configuration file, it may open with `The policy set in Setup`. A session already showing the `overridden` message doesn't show this one.

**Cause:** The policy check, which asks Claude Code which permission rules apply on the host, failed.

**Fix:** The host's managed settings replace your policy unless they contain this value:

```json
{ "parentSettingsBehavior": "merge" }
```

The value affects every application that starts Claude Code under those settings, and it lets that application's allow rules and sandbox allowlists apply. When a `policyHelper` supplies the settings, put the missing limits into the helper's output instead. After the check passes, a session still showing the message adds "Your organization's policy applies on `<host>` again."